**Q: For logging, I'd love to know whether Claude asked for a tool itself or whether the script it wrote did. Is that exposed anywhere?**

Yes, in the `caller` field of the `tool_use` block. With Programmatic Tool Calling (PTC) in the Claude API, Claude can write code that calls tools in the code execution environment, and `caller` tells the two origins apart. The type `direct` means a direct model invocation. In the Claude Cookbook tutorial of November 24, 2025, which uses the beta messages API, `code_execution_20250825` means programmatic invocation. Its Python agent checks each tool-use `block` in `response.content` this way:

```python
tool_name = block.name
caller_type = block.caller["type"]
if caller_type == "code_execution_20250825":
    print(f"[PTC] Tool called from code execution environment: {tool_name}")
elif caller_type == "direct":
    print(f"[Direct] Tool called by model: {tool_name}")
```